**Which cloud-named providers send conversations to Anthropic?**

Users' conversations go to Anthropic, and fall under Anthropic's Commercial Terms of Service, on two of the cloud-named providers that Claude Desktop on third-party (3P) supports. One is Claude Platform on AWS, and the other is Claude Models on Google Cloud (Anthropic managed). They should not be confused with Amazon Bedrock and Google Cloud's Agent Platform, where data handling is governed by Amazon Bedrock and Google Cloud. In 3P mode, the desktop app routes all inference through whichever provider the organization has configured.